`external_key_id`, an optional body parameter of the Claude API's Update Workspace endpoint, is the ID of the customer-managed encryption key (CMEK) configuration to use for the Workspace. Once it is set, data stored for that Workspace is encrypted with the referenced key. Key configurations are created with the External Keys API, and the organization must have CMEK enabled. The field is write-once: an attached key cannot be detached or replaced.

```json
{
  "external_key_id": "ekey_01SDCCSbTxrXDpWc1phhtcfK"
}
```